**Q: Tables in the K-12 lesson plan skill's `lesson.json`: with column headers or without?**

That depends on what the rows hold. In the `k12-lesson-plan-creation` skill from anthropics/k12-teacher-skills, a `table` without `headers` is for term/definition pairs and label/value reference rows. A `table` or `data_table` with `headers` is for real tabular data that has column labels, such as misconceptions, scaffolds or the data set students analyze.

For young readers there is one further setting. With `display: "large"`, cells render in big centered type, which produces a word grid that young students point to and read.